`/marketplace/monetization/entitlements` and `/marketplace/users/{userId}/entitlements` are the two entitlement paths in the Zoom Marketplace API, as inventoried by the Zoom plugin in Anthropic's knowledge-work-plugins repository. Each takes GET. The monetization path gets app user entitlements, and the path containing `{userId}` gets the entitlements of that user. Both sit under the App tag, with these operation IDs:

```
GET /marketplace/monetization/entitlements     getAppUserEntitlementRequests
GET /marketplace/users/{userId}/entitlements   getUserEntitlementRequests
```